**How do I see which Agent Skills are available on the Claude API, and which beta flag does that call need?**

Send this request; it needs no beta header:

```
GET /v1/skills
```

It lists the available Agent Skills, the packages of task-specific instructions and files that Claude loads when relevant. Anthropic's pre-built set includes `pptx`, `xlsx`, `pdf` and `docx`.

Using a skill on the Messages API is also free of beta headers. Call `client.messages.create(...)` in the Python SDK, name the skill in the `container` parameter, for example `container={"skills": [{"type": "anthropic", "skill_id": "pdf", "version": "latest"}]}`, and include the `code_execution_20260521` tool so it can run.